A QA engineer needs three kinds of run from one hosted agent: one on the newest setup, one on an older setup known to work, and one trial with a different prompt that must not alter what her teammates use.

The `agent` field of a Claude Managed Agents session covers all three. Passing the agent's ID as a string uses the latest version. An object pins a version:

```
{"type":"agent","id":…,"version":N}
```

A third form allows per-session overrides:

```
{"type":"agent_with_overrides","id":…}
```

To that object she adds any of `model`, `system`, `tools`, `mcp_servers` or `skills`. Each field she passes replaces the agent's field in full, so an overriding `tools` list is the whole list for that session. The agent itself and its version stay unchanged, which keeps her prompt trial from reaching anyone else.